A team that sells help desk software runs two MCP servers, one for tickets and one for billing, behind a single OAuth authorization server. They worry that a token issued to a customer's ticket agent could also open the billing server.

Claude Managed Agents handles agent access through workload authorization grants, in beta and available by request. A grant is a short-lived JWT that Anthropic sends to the token endpoint to identify an agent and its organization. The request also carries a `resource` parameter, such as `https://mcp.example.com/mcp`, whose value comes from the protected resource metadata. Once every check on the grant passes, the authorization server returns a bearer access token with its audience restricted to that `resource` value. A request naming the ticket server therefore yields a token whose audience is the ticket server alone.